# Task starters for Claude Tag, grouped by the kind of work

A starter is a short prompt that you paste to Claude in Slack and adapt with your own project, service and customer names. Several Claude Tag starters fall into three groups.

**Working from a discussion.** To catch up, ask "what got decided in this thread, and what's still open?" To create an artifact, say "turn this thread into a one-page decision doc". To track a project, ask "where are we on the migration? What's blocked and on whom?"

**Looking something up.** A data question can read "show signup growth by week, and explain the dips discussed above". For an answer from documentation, try "what's our policy on data retention, and which doc says so?" Deal state comes from a prompt like "what's the state of the Acme renewal?" What Claude can do differs per channel, so `@Claude what can you access from this channel?` is a useful first message.

**Standing behavior.** Two starters go on working after the conversation ends. The one for watching monitors sets a schedule: "every morning at 7, check the dashboards and post one line per service". The one for triaging requests saves a rule for the channel:

```text
remember for this channel: when someone tags you on a request, check whether it duplicates something already reported, answer it directly if the answer exists, and otherwise route it to the right owner with a one-line summary. Track recurring themes.
```